A network engineer is drawing a traffic diagram for his agency before staff get an AI pane inside Word and Excel. He needs to know where Office fetches the pane from and where users' logins and messages travel.

For Claude for Microsoft 365, an Office add-in that is in early access in Claude for Government, the agency's Claude for Government host is the central point. Office loads the add-in from that host, and the add-in sends its sign-in and chat traffic to the same host.

Office learns the address from the add-in's manifest, a small XML file that tells Office where to load the add-in from. The host is written into that file. The engineer can open the downloaded manifest and read the `SourceLocation` line, which should name the agency's Claude for Government host.